**Q: Quick one: after going from Claude Max to Ultra, what lands in my Console organization and when?**

The upgrade brings prorated API credits right away, without waiting for the next billing date. From then on, the Claude Console organization linked to your plan receives $200 USD each billing cycle, the Ultra amount, in place of the $100 USD that Max includes.

One exception applies to subscriptions through Google Play. There the $200 USD credit arrives later, by your next renewal at the latest, so don't schedule heavy Claude API work around getting it on upgrade day. You can confirm what has arrived in the **Promotional credits** section of the Console Billing page, `platform.claude.com/spending/billing`.